**Q: There are connectors and plugins on my organization's Config page in Claude for Government that nobody on my team added, and I can't edit them. Where did they come from?**

Check for the label **Inherited from your tenant**. In Claude for Government, connectors and plugins that the tenant has added show up on an organization's Config page with that label, and they cannot be changed from the organization-level page. The missing edit option is expected behavior for an organization owner. You do have one route within your organization: a connector or plugin that you add with the same name takes priority over the inherited one for your members.